One flaky call to an inventory server is giving Dmitri trouble. His habit with Model Context Protocol (MCP) servers is to send a single command that turns up log detail, reproduce the bug, and then send another to turn it back down.

That command, `logging/setLevel`, is removed by SEP-2575, the Final MCP proposal created 2025-06-18 that makes the protocol stateless by default. There is no replacement RPC. The log level is instead specified per request, through the `io.modelcontextprotocol/logLevel` field in the request's `_meta`:

```json
"_meta": {
  "io.modelcontextprotocol/logLevel": "<desired level>"
}
```

Dmitri adds the field to the flaky call itself, and to any other request where he wants that level. Since SEP-2575 is a historical record of the accepted design, he checks the current MCP specification for the requirements now in force.